**Where the results of skill tests are stored**

Results from testing a skill are sorted first by iteration and then by test case: `iteration-1/`, `iteration-2/` and so on form the upper level, and `eval-0/`, `eval-1/` and so on sit inside each of them. None of these folders is built in advance; each is added when it is needed. The tree lives next to the skill's own directory, as its sibling. In the skill-creator skill from the anthropics/claude-plugins-official repository, that top folder is named `<skill-name>-workspace/`.